On-demand compaction cannot start from a history that ends in an unanswered tool call. The Claude API beta `compact-2026-09-04` summarizes earlier messages when a request includes `"compaction": {"type": "summarize"}`, but it rejects that request if the last assistant turn is still waiting on a tool result. The fix is one of ordering: send the outstanding tool results first, and ask for the summary after that.